# Reading the Level 3 results in the Claude Cookbook RAG guide

Retrieval augmented generation (RAG) lets Claude draw on an internal knowledge base to answer domain-specific questions. The Claude Cookbook guide "Retrieval augmented generation", published July 2, 2024, builds such a system in three levels over the Claude Documentation. Level 3 combines summary indexing with re-ranking by Claude.

The guide measures retrieval and end-to-end performance independently. In the recorded run, Claude 3 Haiku generated the answers and Claude 3.5 Sonnet acted as the judge. Level 3 printed these figures:

```
Average Precision: 0.4367
Average Recall: 0.6933
Average F1: 0.5359
Average Mean Reciprocal Rank: 0.865000
End-to-End Accuracy: 0.8100
```

The first four lines describe the retrieval pipeline. The last line describes final answers: 81% of the 100 questions were graded correct. All five values belong to that pair of models, and a re-run on current models will give different absolute numbers.

End-to-end accuracy comes from an LLM judge, a model that compares the pipeline's Generated Answer with a reference called the Correct Answer. Each judgment arrives inside `<content>` tags. The reasoning sits in `<explanation>` tags, followed by either `<is_correct>true</is_correct>` or `<is_correct>false</is_correct>`.

Grading looks at substance, not matching words. On the final question of the recorded run, Claude 3.5 Sonnet accepted a shorter answer about specifying an API key. That answer named both methods, the `ANTHROPIC_API_KEY` environment variable and passing the key when initializing the client. It contradicted nothing in the reference and left out nothing critical, so its brevity did not count against it.